`oncall-init`, the setup skill in Anthropic's claude-tag-oncall plugin for @Claude in Slack, handles a service that has no alert rules by proposing a starter alert set, with every threshold marked "(proposed)". When setup closes, the skill makes two offers. One is scheduled routines. The other is mining the team's resolved incidents into playbooks that carry hit and miss counts, and this second offer is opt-in, placed behind a consent question.